**Where the MCP Inspector writes `secrets.json`**

Looking inside `~/.mcp-inspector/storage` for the MCP Inspector's secrets file turns up nothing on a default setup, because the file sits next to that directory, at `~/.mcp-inspector/secrets.json`. Two environment variables can relocate it. Setting `MCP_STORAGE_DIR` puts `secrets.json` inside the directory you name. For an exact path that wins even when `MCP_STORAGE_DIR` is set, use `MCP_INSPECTOR_SECRET_FILE`.